**Q: First time through the EFS signup. The portal wants to know how each of our orgs is "used". What do the two options mean, and is my answer just a survey?**

It's more than a survey: your answer about use can take effect immediately. Before you accept the terms for Enterprise Frontier Safeguards (EFS, in beta on Claude Platform), the Verification Portal can ask how your company uses your organization and the organizations linked to it, and whether each processes protected health information (PHI).

**Internal use** means only your own team uses Claude, for coding help for example. **Customer use** means people outside your business use your product or service. That label applies even when the product is free and even when end users cannot prompt the model.